**Changing a runner's egress rule without losing the VM**

Stopping or restarting the systemd unit that loads a runner's egress rule takes the runner down with it, and the VM must be replaced afterward. This applies to Claude Code self-hosted runners that run directly on a Linux VM behind the self-hosted Agent Proxy, currently in public beta. To pick up an edited rule, such as a new accept line for an SMB server, reload the unit instead. The unit is named `claude-runner-egress`, so the command is `sudo systemctl reload claude-runner-egress`.